A translation agency's glossary plugin never reached its linguists. The automatic check gave up without reading any file, and the folder held both `Terms.md` and `terms.md`, added by two different editors.

In the Plugins API on Claude Platform, that check is the content scan, reported in a version's `content_scan` object. A `status` of `errored` with `reason` `scan_invalid_archive` means the scan refused or could not process the archive. Rerunning it does not help, so change the files and store a new version.

Causes include very repetitive content and two file paths that differ only in letter case, Unicode normalization, or trailing dots and spaces. A plugin synchronized from Git can end up with such a pair, for example `Read.md` and `read.md`. The agency renames one of its two files. Requests that send the `ce-plugins-2026-09-01` beta see this `reason` value with hyphens in place of underscores.